Every time Henrik tweaks his code-review checklist for Claude, he zips it and uploads it just to see whether the change worked. He already uses Claude Code in his terminal and wants a shorter loop.

The checklist is a custom skill, a folder with a `SKILL.md` file that Claude loads when a task matches its description. Claude Code lets him try it with no upload. He copies the skill folder into `~/.claude/skills/`, so the file ends up here:

```text
~/.claude/skills/my-skill/SKILL.md
```

Then he starts `claude` in any project and either describes a task the skill covers or types `/my-skill` to run it directly.

That directory isn't the only place Claude Code looks. It also loads skills from a project's `.claude/skills/` folder and from plugins.